The description of Datadog's Code with Claude session in San Francisco reports a problem that arose as the company's AI coding sessions grew more ambitious. Those sessions produced reusable tools for three kinds of work: verification, debugging and orchestration. According to the description, the tools sprawled into unmaintainable one-offs, which is the problem that Datadog's Temper framework was built to address.